**Q: I'm buried in Slack and email every morning. Is there a real example of someone using Claude Cowork to dig out?**

A: Austin Lau, who manages growth marketing at Anthropic, described a "daily briefing" task in his June 3, 2026 article. It runs every morning at 6am, with Claude Cowork connected to his Slack and Gmail. His prompt tells it to review his unread emails and the channels he cares about, sort them into buckets, and produce a short report. That report gives him a TLDR (a brief summary) of what to look into, flagged emails grouped by type, channel summaries, and any overnight product-related incidents that could have affected marketing. Lau said anyone drowning in Slack and email can run some version of it.